A car rental company's paperwork tool bundles a form-reading script for Claude, but the instructions give only the file name, with no arguments and no hint of what comes back. The tool uses an Agent Skill, a `SKILL.md` instruction file packaged with scripts that Claude can run. A good entry for a utility script has three parts: the name with a one-line purpose, the exact bash command, and the output format.

````markdown
**analyze_form.py**: Extract all form fields from PDF

```bash
python scripts/analyze_form.py input.pdf > fields.json
```

Output format:
```json
{
  "field_name": {"type": "text", "x": 100, "y": 200},
  "signature": {"type": "sig", "x": 150, "y": 500}
}
```
````

This entry tells Claude what `analyze_form.py` is for, how to invoke it, and that `fields.json` maps each field name to a `type` and its `x` and `y` values.